# Design note: what ends a Claude for Government admin API key

Admin API keys give scripts read-only access to Claude for Government audit events, usage reports, or both. A team that plans how to manage them needs to know which events revoke a key and which leave it in place.

| Event | Is the key revoked? |
| - | - |
| Time passes | No, because keys never expire |
| Someone who has the key changes role or leaves | No, because keys aren't tied to their creator |
| The **Compliance API**, **Analytics API**, or **Tenant usage keys** setting is turned off | No |
| An Owner, Primary Owner, or tenant administrator revokes it | Yes |
| Anthropic revokes it, for example after a leak | Yes |
| The organization is deactivated | Yes, along with all of that organization's keys |

Turning a setting off is therefore no substitute for revoking. Any key that wasn't revoked works again as soon as the setting is back on.

Deactivation behaves differently, since it does revoke the keys. If Anthropic later reactivates the organization, its tools need newly created keys.

Who handles a key depends on the portal where it was created. Owners, Primary Owners, and tenant administrators can revoke any of an organization's keys in the organization admin portal. A key created in the tenant admin portal is rotated or revoked there by a tenant administrator, under **Settings > Admin API keys**, or under **Settings > Compliance API keys** if the portal shows that instead. The steps match those in the organization portal. Anthropic can revoke keys that were created in either portal.